`commonroom_list_action_destinations`, called with the action `enroll_in_sequence`, lists the enrollment destinations in the Common Room plugin's compose-outreach skill. From that list Claude is told to recommend the sequence whose name or steps fit the chosen outreach hook and to say why. It asks for the sending mailbox when the provider needs one, and Zoom Engage sends as the seller by default. If the Sequences category is disabled, Claude is to stop and say that a workspace admin can allow it.